**`progress.json` in the asset-comps skill**

`progress.json` is the required loop-control file of the asset-comps skill in Anthropic's anthropics/life-sciences repository. Claude writes it after every phase or revision. It has four fields: `complete`, `output_file`, `current_phase` and `iteration_notes`. While work is under way, it looks like this:

```json
{
  "complete": false,
  "output_file": null,
  "current_phase": "enumeration",
  "iteration_notes": "[running log of what each phase did and the choices made]"
}
```

Once the run finishes, `complete` becomes `true`, `output_file` becomes `"competitive_map.md"` and `current_phase` becomes `"synthesis"`.